`model_dump()` without arguments is unsafe for a `compaction` block in the Anthropic Python SDK. It inserts `citations: null` and `text: null`, and the Claude API rejects the block in that form. The block is the signed summary returned by on-demand compaction (beta `compact-2026-09-04`), and `client.beta.messages` is the recommended path for it. Code that goes through `client.messages` and serializes blocks by hand has two safe choices, shown here for a `block` taken from the response content:

```python
block.to_dict()
block.model_dump(exclude_none=True)
```